**Built-in tools and permissions in the Claude Agent SDK**

Built-in tools and permissions are two Claude Code capabilities available in the Claude Agent SDK for Python and TypeScript. The built-in tools read, write, and edit files, run commands, and search the web. Permissions determine how those tool calls are allowed: they control which tools run automatically and which ones need approval.